A data engineer who normally writes synchronous scripts wants to watch a Claude agent tick off its steps, but he isn't sure what to import or how to start the loop.

A todo tracker in the Python Agent SDK needs six names from `claude_agent_sdk`: the `query` function, `ClaudeAgentOptions`, two message classes and two block classes. He iterates the stream with `async for` and starts the coroutine with `asyncio.run(main())`.

```python
import asyncio

from claude_agent_sdk import (
    query,
    ClaudeAgentOptions,
    AssistantMessage,
    UserMessage,
    ToolUseBlock,
    ToolResultBlock,
)

async def main():
    prompt = "Build a complete authentication system with todos"
    async for message in query(
        prompt=prompt,
        options=ClaudeAgentOptions(env={"CLAUDE_CODE_ENABLE_TODO_TOOLS": "1"}),
    ):
        ...

asyncio.run(main())
```

The `env` entry turns on the task-tracking tools for models that lack them by default, meaning anything other than Claude Opus 4.7, Claude Sonnet 4.6, Claude Haiku 4.5 and earlier models. A single-shot `query()` raises after yielding an error result, so the finished loop belongs inside `try`/`except`.